Imagine a product that sends end customers' Claude requests through both of Amazon Bedrock's endpoints from an account with zero data retention (ZDR). Its engineer sets the retention mode to `none`, the mode that blocks models that would store requests or responses, on one endpoint and considers the job finished. A second change is still outstanding, and the work repeats in each AWS region the product uses. (An account or project serving Claude Fable shouldn't change its mode at all.) The reason for the second change is that `bedrock-runtime` and `bedrock-mantle` hold separate data retention settings.